**The attorney brief before signature**

When a non-lawyer has not had attorney review before signature, the `vendor-agreement-review` skill in Anthropic's claude-for-legal repository has Claude generate a 1-page summary to bring to an attorney. It covers the counterparty, contract value, the issues found and how they resolved, any risk the lawyer accepted, and what to ask the attorney before the envelope goes out. For finding a legal professional, it points to a professional regulator's referral service: the state bar in the US, the SRA/Bar Standards Board in England & Wales, the Law Society in Scotland/NI/Ireland/Canada/Australia, or the local equivalent.